**Q: I always put my cache breakpoint on the last message. Where does it go when the last message is a one-turn system reminder?**

Put it on the user turn just before the reminder. In the Claude API, a turn-scoped system message, meaning a `role: "system"` message with `"clear_at": "next_user_message"`, takes no `cache_control` marker. If your code attaches the prompt-cache breakpoint to whatever comes last, add a case that steps back to the preceding user turn, typically the one holding the `tool_result` blocks.

The content is restricted too: a turn-scoped message carries `text` only. These messages require the beta `mid-conversation-system-clear-at-2026-08-21`.

```json
{"role": "system", "clear_at": "next_user_message", "content": "..."}
```